When a retailer shut down its holiday shopping assistant in January, Mei, the operations engineer, was left with a cleanup list. One item was the service account that the project had used in the company's Claude API organization. She wanted to retire it.

The Claude API has an archive action for this. It is a `POST` to the account's own path with `/archive` added at the end, where `{service_account_id}` stands for the ID of the account:

```
POST /v1/organizations/service_accounts/{service_account_id}/archive
```

Mei's Admin API key will not work for the request, since Admin API keys are not accepted on this endpoint. Archiving requires an OAuth access token with the `org:admin` scope. She can get one from `ant auth login --scope org:admin` or from a workload identity federation rule.